# Background work and session handoff in Claude Code 2.1.285

A Claude Code session can involve work that the user is not watching: whole sessions that run in the background, shell commands started in the background, and subagents that carry out a task and report to a caller. Version 2.1.285 of Anthropic's coding tool adjusted the rules for each kind.

Background shell commands gained a time limit. A Bash or PowerShell command started with `run_in_background` now stops when its `timeout` is reached. The default is 30 minutes and the maximum is 2 hours. When a command is stopped this way, Claude is notified.

Subagents in auto mode, one of Claude Code's permission modes, gained a clearer end point. A subagent's run finishes as soon as it hands its report back to its caller. Previously it could take extra turns that reached no one.

Background sessions became easier to reach. `/resume` and `claude --resume` used to refuse a session that was running in the background, and they now open it. A prompt supplied as `claude --resume <id> "prompt"` is delivered to that session as its next turn. The release also added a route into the Claude desktop app: `claude --desktop` opens the app on the current directory, and adding `--continue` or `--resume <id>` opens it on a session.

One capability was narrowed. In `/memory`, Auto-memory can no longer be turned on from a background session, or from a session that one of Claude Code's own tools started. The restriction runs in one direction only, because turning Auto-memory off from those sessions still works.